# How to record a plant's rates in Claude for Manufacturing

Claude for Manufacturing, a plugin in the `anthropics/claude-plugins-official` repository, needs a few commercial rates to price work, such as labor, burden (overhead) and margin. A plant can supply them in two ways.

**Through the `onboarding` skill, step 10**

1. Read the notice first. Before any question is asked, the skill tells you that the numbers go on the plant's private rates page in your Claude account. They never go on the setup page, which a teammate may be shown.
2. Answer each rate question, which is put in plain language.
3. For margin, give a default and then any customer or job type that differs. The skill writes this as JSON:

```
{"default":0.32,"by_customer":{"EXAMPLE-AEROSPACE":0.28},"by_job_type":{"prototype":0.45}}
```

4. Check the approval draft, the summary shown before anything is saved. The values appear once, in a section of their own, so that you can catch a typo.
5. Give an explicit yes. Only then are the rates written as **confirmed**, along with the name of the person who gave them and the date.

**Through the environment**

The stricter route is to set variables such as `MFG_BURDEN_RATE` in the environment where your Claude session runs. `onboarding` then confirms that the value is readable by name alone, for example `"burden rate is set"`, and the plant profile records that rate as *set in environment*.

**What to expect afterwards**

Once a rate has been written, the skills confirm it by name, as in "labor rate is confirmed in the plant profile", and do not quote the number in that confirmation. The value still does its job: a rate on file from either route is multiplied out and displayed on internal artifacts, because showing the figures is the point of a cost basis.